**Q: My rule is simple: nonzero tokens on an attempt means we paid for it. Does that hold for Claude's server-side fallback?**

Not for declined attempts. In server-side fallback, the Claude API beta that retries a refused request on another model, a declined attempt reports its tokens in `usage.iterations` whether or not it's billed. The numbers alone can't settle the question.

Check when the decline happened first. If the model declined partway through its output, the attempt is billed. If it declined before any output, the attempt is billed only in the billed categories, so you need the category. Find the `fallback` block that follows the declined attempt, read `trigger.category` on it, and compare that value with the billed categories.